**Sharing a Claude plugin without listing it publicly**

Not every plugin has to appear in Anthropic's directory, the catalog people browse inside Claude at claude.ai/directory. Suppose a developer writes a plugin meant for colleagues and has no wish to publish it for everyone. That developer can skip the public listing and either roll the plugin out to their whole organization or distribute it through their own marketplace for Claude Code.